**Q: So my Remote Control connection failed, I kept working in the Claude Code terminal for a while, then reconnected. Now the session I had open at claude.ai/code is gone from the list. Did it get deleted?**

Most likely it was archived. Remote Control links your local Claude Code session to a server session that you see at claude.ai/code and in the Claude app. After a connection failure, you reconnect by running `/remote-control`.

If the conversation changed in either of two ways in the meantime, Claude Code archives the server session it had been using. One is compaction rewriting the conversation, and the other is you switching conversations with `/resume`. In both cases you can still find the earlier session among your archived sessions at claude.ai/code.